**How do I stop a flagged agent while I work on it?**

*Self-hosted Claude Managed Agents. Risk detection flagged an agent and I don't want it running until it's fixed. Steps?*

Pause it, fix it, then resume it:

1. Go to the page with the agent's findings, click **Pause agent**, and confirm.
2. Apply the fix, then update the existing sessions. They keep the tools they started with, so update each one's tools or archive it.
3. Click **Resume**, and confirm with **Resume agent**.

Know the cost before step 1. A pause stops all running sessions, blocks new ones, and ends the sandboxes of all of the agent's sessions. Those sandboxes don't return when you resume.